# How to run `/demand-draft` from intake to saved draft

This procedure covers the demand-draft skill in the litigation-legal plugin of anthropics/claude-for-legal, which drafts demand letters. The command accepts these arguments:

```
/demand-draft [slug] [--skip-gate] [--version=N]
```

The slug names the demand's folder under `demand-letters/`.

**Step 1: Have the intake ready.** The skill begins by loading this file:

```
~/.claude/plugins/config/claude-for-legal/litigation-legal/demand-letters/[slug]/intake.md
```

Claude is told to refuse if the file is missing. For material demands, it also refuses when the intake's strategic block is empty.

**Step 2: Let the practice settings load.** Next comes `~/.claude/plugins/config/claude-for-legal/litigation-legal/CLAUDE.md`, read for demand-letter practice, house style and the seed-doc table.

**Step 3: Work through the pre-draft gate.** Expect to address the privilege filter, admission risk, accord-and-satisfaction, FRE 408 posture (the federal settlement-communication rule), the waiver scan, tone and factual accuracy. The workflow says not to proceed until every one of these seven items is engaged.

**Step 4: Review the draft in chat.** If `CLAUDE.md` provides a seed doc, it serves as the template; otherwise a soft template for the demand type is used. The draft appears in chat and is revised until you approve it.

**Step 5: Collect the files.** The skill writes `draft-v[N].docx`, using the docx skill, and a post-send checklist named `checklist.md`. Both land in the `demand-letters/[slug]/` folder.

**Step 6: Decide on a matter.** Finally, the skill assesses the demand's materiality by heuristic and offers to create a matter. Answering yes hands the work to the `matter-intake` skill with fields pre-populated.